`multiagent.multiagent_20261001` is a nested block in the `anthropic_beta_agent` data source of the Anthropic Terraform provider, which is in public beta. It describes part of the multiagent orchestration configuration of a Claude Managed Agents agent through three read-only attributes:

- `advisor`: whether the session's primary thread can consult an advisor model.
- `subagents`: whether the agent can spawn session threads.
- `workflows`: whether the agent can start workflow runs.